Nate Parrott's projects in Claude Design, the Anthropic tool he built, included three examples he listed in July 2026. One was a subway-times app with adjustable animation controls for dialing in the physics of the motion. Another was a set of Instagram-style color controls, with sliders and presets for tweaking an app's color scheme rather than describing colors in words. The third was a redesign of the Claude Design editor, explored inside the tool with two teammates, which he said would not ship as-is.